**Bare-name matching for plugin skills in Claude Code**

Bare-name matching means that Claude Code's command completion finds a plugin skill by its name without the plugin prefix. For a skill named `myplugin:deploy-app`, typing `/deploy` is enough to match it. The short form is only for finding the skill. When you insert the match, Claude Code writes out the full name:

```text
/myplugin:deploy-app
```